**Troubleshooting: saving a Claude Files API download to disk in TypeScript**

*Symptom.* Code calls `client.files.download` in the Anthropic TypeScript SDK and hands the result straight to a file-writing function, and the file's bytes are not what gets passed along:

```typescript
const result = await client.files.download("file_011CNha8iCJcU1wXNR6q4V8w");
await fs.promises.writeFile("output.txt", result); // wrong: result is not the bytes
```

*Cause.* The Claude Files API holds files that Messages API requests reference by ID, and `download` is the method that fetches a file's content. Its promise resolves to a response object. The bytes are one step further away, and they are read by awaiting `arrayBuffer()` on that response.

*Fix.* Await the download, await `arrayBuffer()`, wrap the result with `Buffer.from`, and write the buffer:

```typescript
import Anthropic from "@anthropic-ai/sdk";
import fs from "fs";

const client = new Anthropic();

const response = await client.files.download("file_011CNha8iCJcU1wXNR6q4V8w");
const content = Buffer.from(await response.arrayBuffer());
await fs.promises.writeFile("output.txt", content);
```

*Other things to check.* The argument is the file ID string itself, passed positionally, which is also how `retrieveMetadata` and `delete` receive it. A filename is not a file ID.

Confirm the installed SDK version as well. Calling `client.files` without a beta header needs version 0.119.0 or later. The Files API has left beta, so current code has no need for the older `files-api-2025-04-14` header.

The platform matters too, because the Files API is not offered on Amazon Bedrock or Google Vertex AI.